`forceLoginMethod` is a Claude Code setting, added in version 1.0.32, that bypasses the login selection screen. A few releases later, version 1.0.37 of Anthropic's terminal coding tool took something away: it removed the ability to set the `Proxy-Authorization` header via `ANTHROPIC_AUTH_TOKEN` or `apiKeyHelper`.